**Unanswered elicitations in non-interactive Claude Code sessions**

"No answer came" and "do not repeat the call" are, in substance, the two messages Claude receives when an MCP server has asked for input through an elicitation, nothing has answered it, and the tool call runs out of time. This applies to non-interactive sessions. Claude Code put that content into the MCP tool call timeout error in version 2.1.310.